# How to check Code sessions before setting `codeSessionRetentionDays` in Claude Desktop on 3P

The `codeSessionRetentionDays` key makes Claude Desktop on third-party (3P) delete Code sessions that have been idle for 1 to 3650 days. More than the conversation can go, so review these points first.

1. **Look at Git worktrees.** The app removes the session, its conversation, and its worktree. The worktree stays in some cases, such as when it has uncommitted changes or the session is pinned. Other files in a working folder that the user chose are left alone.
2. **Find sessions started without choosing a folder.** The app made a private folder for each, and it deletes that folder with every file inside unless another session still uses it. On 19.28495.1 or later, the session and folder are kept while any file there has changed within the period.
3. **List sessions that came from the terminal.** A Claude Code session resumed in **Code**, or brought in through **Help > Troubleshooting > Import Claude Code CLI Sessions…**, works on the terminal's own transcript in `~/.claude/projects/`. That transcript is deleted with the session, except in some cases, for example when Claude Code is running the conversation or wrote to the transcript in the last `codeSessionRetentionDays` days.
4. **Expect two behaviors on 20.3155.0 or later.** Addresses visited in the built-in browser that are older than the period are deleted. An idle session is kept past the period while a session forked or started from it is in use or hasn't been idle for the period itself.
5. **Decide on remote sessions.** Sessions on an SSH host or in WSL are unaffected unless `codeSessionRetentionIncludeSshAndWsl` (18.19841.0 or later) is `true`. Even then, all files on the host or in the WSL distribution stay, worktrees and Claude Code's transcripts included.